**Are any LiteLLM versions unsafe to use as a gateway for the Claude Office add-ins? A teammate pulled `latest` on October 21, 2026.**

Yes. LiteLLM PyPI versions 1.82.7, 1.82.8, and 1.107.0 contained credential-stealing malware and must not be installed. For part of October 21, 2026, the LiteLLM Docker images tagged `v1.107.0`, `latest`, `main-latest`, and `main-stable` also pointed to a compromised image.

Your teammate's system should be treated as compromised, as should any system that installed one of those PyPI versions or pulled or started one of those images that day. Before running anything else on it, follow LiteLLM's steps for the matching incident: [March 2026](https://docs.litellm.ai/blog/security-update-march-2026) or [October 2026](https://docs.litellm.ai/blog/security-incident-oct-21-2026). Those steps include rotating every credential that the system could reach.